Criteria in an outcome rubric, the markdown scoring document used by Claude Managed Agents (beta), are each scored independently by the grader that evaluates the agent's artifact. A vague line therefore yields a noisy evaluation. "The data looks good" is the kind of wording to avoid. "The CSV contains a price column with numeric values" is the kind to write, since it is explicit and can be graded.